**Test plan: the 400 errors that a fallback credit retry can repair**

A Python client retries refused Claude API requests on a fallback model, sending the token from the fallback credit beta (`fallback-credit-2026-07-01`). This function maps a 400 error message to the next action:

```python
def next_step(message: str) -> str:
    if not message.startswith("fallback_credit_token:"):
        return "fallback_model_validation"
    if "appended-assistant retry form is not available" in message:
        return "drop_assistant_message"
    if "must be omitted from the retry" in message:
        return "drop_listed_fields"
    if "cannot be combined with `fallbacks`" in message:
        return "drop_fallbacks"
    return "other_token_error"
```

**Case 1, no prefix.** All token errors open with `fallback_credit_token:` and, unless stated otherwise, are 400 `invalid_request_error` responses. A 400 without the prefix is the fallback model's own validation. Expect `fallback_model_validation`.

**Case 2, output format.** The refused request set `output_config.format`, and the retry appended the refusal's assistant content. Expect `drop_assistant_message` for:

```text
fallback_credit_token: the appended-assistant retry form is not available for requests with output_format set; resend the original request body (without the appended assistant message) to redeem this token.
```

**Case 3, forced tool.** Run it once with `tool_choice` of `any` and once with `tool`. Expect `drop_assistant_message` for:

```text
fallback_credit_token: the appended-assistant retry form is not available for requests with a forced tool_choice; resend the original request body (without the appended assistant message) to redeem this token.
```

**Case 4, unsupported settings.** The refused request used settings that the fallback model doesn't accept. The message is `fallback_credit_token: {fields} must be omitted from the retry to redeem the token`. Expect `drop_listed_fields`, and assert that the resend carries the same token.

**Case 5, `fallbacks` set.** The retry includes the `fallbacks` parameter and gets ``fallback_credit_token: cannot be combined with `fallbacks` ``. Expect `drop_fallbacks`.